`-c` (long form `--continue`) and `--session-id <id>` are the resume flags of `claude remote-control`, the server mode of Claude Code's Remote Control feature for reaching local sessions from another device. `--continue` brings back the session that the last server in this directory started with, instead of creating a new one. `--session-id` brings back one session identified by its ID. Both need Claude Code v2.1.200 or later. They can't be combined with each other, or with `--spawn`, `--capacity`, or `--create-session-in-dir`.

```bash
claude remote-control --continue
```